Whenever one setting of its pipeline's Claude access needs adjusting, a chess-coaching site retires the whole entry and builds a fresh one. To inspect that entry, its script downloads the full list and searches for the ID.

Neither detour is needed. The entry is a Workload Identity Federation (WIF) federation rule (`fdrl_...`), which binds an identity provider's issuer record to a service account, and the Claude Admin API addresses each rule individually:

```text
GET  /v1/organizations/federation_rules/{rule_id}
POST /v1/organizations/federation_rules/{rule_id}
```

`GET` reads the rule and `POST` updates it. Both live on `https://api.anthropic.com` and need the API version header and an OAuth token with the `org:admin` scope; Admin API keys are not accepted. One limit applies to updates: an OAuth caller can only modify rules whose `oauth_scope` is `workspace:developer` or `workspace:inference`. A rule with any other scope is changed in the Claude Console.